**Q: I'm pretty new to this. I read about a setup where a cheaper Claude model does the work and asks a smarter one for a plan. We're on the Anthropic-managed Google Cloud offering. Are any Sonnet or Haiku models supported for that?**

Yes. The feature you read about is the advisor tool: a faster, lower-cost executor model consults a higher-intelligence advisor model mid-generation, then continues with the task. On Claude Models on Google Cloud (Anthropic managed), it is in beta through the Messages API.

Four Sonnet models are supported on that platform: Claude Sonnet 5.6, Claude Sonnet 5.5, Claude Sonnet 5 and Claude Sonnet 4.6. Two Haiku models are supported as well: Claude Haiku 5.5 and Claude Haiku 4.5.